Not every block in a Claude API response has to be text, so C# code that displays the answer first narrows the blocks down. One approach unwraps each block through `.Value` and keeps only the `TextBlock` instances with LINQ, which needs `using System.Linq;`. The alternative in the C# SDK is a plain loop that tests each block with `block.TryPickText(out var text)`.

```csharp
foreach (var text in response.Content.Select(b => b.Value).OfType<TextBlock>())
{
    Console.WriteLine(text.Text);
}
```